**Questions and answers: getting a first OpenTelemetry span out of the Anthropic SDK**

*Do my Claude API calls need to change?*
No. A span is OpenTelemetry's record of one operation, and the object that creates spans and hands them to an exporter is called a tracer provider. The Anthropic SDK uses whichever provider your application has registered, so `client.messages.create(...)` is written the same way with or without tracing.

*When does registration have to happen?*
Before the first call that you want traced.

*Can I check this without an observability platform?*
Yes. In Python, a console exporter prints each span to the terminal:

```python
from anthropic import Anthropic
from opentelemetry import trace
from opentelemetry.sdk.trace import TracerProvider
from opentelemetry.sdk.trace.export import ConsoleSpanExporter, SimpleSpanProcessor

provider = TracerProvider()
provider.add_span_processor(SimpleSpanProcessor(ConsoleSpanExporter()))
trace.set_tracer_provider(provider)

client = Anthropic()
message = client.messages.create(
    model="claude-opus-5-6",
    max_tokens=1024,
    messages=[{"role": "user", "content": "Name three rivers."}],
)
print(message.content)
```

One call yields one span, named `anthropic.messages.create`.

*What changes once I have a platform?*
The exporter. Take out the console exporter and put in an OTLP exporter aimed at your observability platform.

*Can SDK spans go to a provider other than the registered one?*
The `tracer_provider` option selects the provider that receives them. TypeScript, Java and PHP spell it `tracerProvider`, Go uses `option.WithTracerProvider()`, Rust uses `OpenTelemetry::tracer_provider()`, and C# uses `AddSource("com.anthropic.sdk.csharp*")`. When you leave the option alone, the registered provider gets the spans.